A mid-conversation system message is one way to deliver developer instructions to Claude during tool use on the Claude API. It is available on supported models only. It serves as an alternative to placing the instructions inside a `tool_result` block, where Claude may treat them as untrusted third-party content. The other option is to send the instructions in a `user` turn after the `tool_result` block.